After a company merger, a DevOps technician at an electronics reseller must move an assistant built with the Claude Agent SDK onto Google's cloud, and he cannot find a client object to replace. In Anthropic's commerce-agents repository, the Agent SDK runtimes pick their platform through environment variables placed in `options.env`, with the Anthropic API as the default. For GCP Vertex AI he sets:

```bash
CLAUDE_CODE_USE_VERTEX=1
```

The same mechanism covers the other targets. AWS Bedrock is selected with `CLAUDE_CODE_USE_BEDROCK=1` or `CLAUDE_CODE_USE_MANTLE=1`, Microsoft Foundry with `CLAUDE_CODE_USE_FOUNDRY=1`, and an in-house gateway with `ANTHROPIC_BASE_URL`. The `client=` argument he was searching for belongs to the repository's Messages API runtimes, a separate path.